A site reliability engineer named Tomasz is writing a maintenance script that pauses delivery of Claude spans to his team's collector. His company uses Claude Platform on AWS, and the snippet he copied points at `api.anthropic.com`. He needs the address for his own platform.

The collector is registered as a telemetry destination, an OTLP/HTTP endpoint that receives OpenTelemetry spans, and the Update a Telemetry Destination endpoint changes it. On Claude Platform on AWS, the POST goes to this URL:

```
https://aws-external-anthropic.$AWS_REGION.api.aws/v1/organizations/telemetry_destinations/$DESTINATION_ID
```

The AWS region is part of the hostname, between `aws-external-anthropic` and `api.aws`, so the script has to set `AWS_REGION` before it builds the URL. `DESTINATION_ID` is the destination's ID, which starts with `tdst_`. To pause deliveries, Tomasz sends the body `{"state": {"type": "disabled"}}`. Spans produced while the destination is disabled aren't delivered later.